**Q: How do I get Claude's response as it arrives in Python? And is the async version a different API?**

Pass `stream=True` to `client.messages.create`. The Anthropic Python SDK then streams the response using Server-Sent Events (SSE), and you loop over the events:

```python
from anthropic import Anthropic

client = Anthropic()

stream = client.messages.create(
    max_tokens=1024,
    messages=[{"role": "user", "content": "Hello, Claude"}],
    model="claude-opus-5-6",
    stream=True,
)
for event in stream:
    print(event.type)
```

The asynchronous client, `AsyncAnthropic`, has the same interface. Await the call and iterate with `async for` inside an async function:

```python
from anthropic import AsyncAnthropic

client = AsyncAnthropic()


async def main() -> None:
    stream = await client.messages.create(
        max_tokens=1024,
        messages=[{"role": "user", "content": "Hello, Claude"}],
        model="claude-opus-5-6",
        stream=True,
    )
    async for event in stream:
        print(event.type)
```